**Zoom Video SDK for Web: camera on, camera off, switch camera. Which object?**

Use the Stream that `client.getMediaStream()` returns, fetched after the client has joined the session. It carries the camera calls and the calls that attach or detach a user's video:

```javascript
client.getMediaStream().startVideo()
client.getMediaStream().stopVideo()
client.getMediaStream().switchCamera(deviceId)
client.getMediaStream().attachVideo(userId, quality)
client.getMediaStream().detachVideo(userId)
```

`startVideo()` turns the camera on and `stopVideo()` turns it off. `switchCamera(deviceId)` moves to a different camera. To show a particular user's video, pass their ID and a quality to `attachVideo(userId, quality)`, and remove it again with `detachVideo(userId)`.